**Why instructions at the filesystem root go unread**

Suppose you start Claude Code in `/app` and the instructions you saved at `/CLAUDE.md` never take effect. Claude Code does look upward at launch, collecting instruction files from the working directory and its parent directories, but that upward check leaves out the filesystem root. Move the content to `/app/CLAUDE.md`. The files gathered in this launch-time search are `CLAUDE.md`, which carries persistent instructions for Claude, and `CLAUDE.local.md`, which carries your personal notes for the project.